**An AI-native operating system for frontline work**

An AI-native Frontline Operating System, billed in an Anthropic customer case study as an industry first, came out of a co-creation partnership between Anthropic and a small North American company in the recruiting industry. That company is Fountain, which makes a platform for managing frontline workforces. The Anthropic product named in its case study is the Claude Platform.